Tomás extends the Claude Agent SDK email agent demo for his own inbox. He stores upcoming appointments in a loose object, and each script that touches it assumes a different starting shape.

The demo's UI State and Components Specification, an undated proposal with an unchecked implementation checklist, addresses this with a UI state template: a typed declaration of one kind of persistent data. In TypeScript it looks like this:

```typescript
interface UIStateTemplate<T = unknown> {
  id: string;
  name: string;
  description?: string;
  initialState: T;
}
```

Only `description` is optional, and the generic `T` types the initial state. Each state file exports its template under the name `config`. The proposed calendar example matches what Tomás needs:

```typescript
export const config: UIStateTemplate<MeetingCalendarState> = {
  id: "meeting_calendar",
  name: "Meeting Calendar",
  description: "Tracks events and meetings",
  initialState: { events: [] }
};
```